**I remember having to coax Claude into multiple tool calls. Still true?**

It's been a while since I built on the Claude API. My mental model is one tool call per turn unless you beg. Is that what I should expect from a Claude 4 or later model?

**Answer:** That picture is out of date for those models. Claude 4 and later models make parallel tool calls by default, returning several `tool_use` blocks in one assistant turn, when a request benefits from multiple tools.

Prompting still has a role. For all Claude models, targeted instructions increase the likelihood of parallel calls. You can put the instruction in the system prompt, or in a specific user message such as "Check the weather in Paris and London simultaneously."